The policy-lookup skill, part of the human-resources plugin in Anthropic's anthropics/knowledge-work-plugins repository, lists its common policy topics under seven headings. In order, they are PTO and Leave, Benefits, Compensation, Remote Work, Travel, Conduct and Growth. Each heading is followed by a short list of subjects; Conduct, for instance, includes the code of conduct.